A stop affects the agent more than its scripts in a Claude Managed Agents session with async tools (beta, select models). It halts the agent, yet usually leaves open the scripts, which are the short programs that the agent wrote to call tools. The budget, a refusal and many errors each cause a stop. Safe use of async tools matters most when a tool takes a risky step, with a deploy or a payment as examples.